**Decision guide: project, skill, schedule or sharing for recurring forecasts in Claude**

Once Claude has run base, upside and downside scenarios on your financial driver model, four features make the work reusable. Choose by what you need to keep.

**You re-forecast every month and want everything in one place: create a project.** Build it from the working folder, the folder on your machine that you gave Claude access to in the Claude desktop app. The model, memory and scheduled runs remain attached to the project.

**You want your own standards applied every time: save a skill.** Tell Claude your rules first, such as your scenario sensitivities and memo format, then send:

```
Make what we've done in this task so far into a skill called /forecast-scenarios.
```

Review the result, and save it if Claude hasn't already done so.

**You want the refresh to happen without starting it yourself: schedule a task.** The re-forecast falls due monthly after actuals close, so a weekly check for the new close fits. Open Scheduled in the sidebar, or ask Claude:

```
Set up a scheduled task for every Monday at 9am: if new actuals have closed, run /forecast-scenarios against them, write the updated model and scenarios to Planning / FY-forecast, and save the assumptions memo alongside.
```

A scheduled task can use a folder on your computer only while the computer is on and awake with the Claude desktop app open.

**Several people own forecasts: share the skill.** It carries your driver tree, sensitivities and memo format, so each financial planning and analysis (FP&A) partner runs the same model the same way and leadership receives one consistent set of scenarios.